**I've searched the connectors directory for Link twice and found nothing. Where is it?**

You won't find it there. Link, Stripe's digital wallet, is built into Claude Duet, so it isn't listed in the connectors directory and you connect it in Claude Duet itself:

1. Select your avatar in Claude Duet.
2. Select the option to connect payments, then choose Link.
3. Sign in to your Link account and approve access.

Claude Duet is a research preview for Pro and Max plans in the US, and Link requires a US payment method. Link isn't available in Claude, Cowork, or Claude Code for now.